Mei is debugging her streaming code for the Anthropic C# SDK. Each time the reply contains a tool call, the arguments she reads at the start of the call are an empty object, and on one interrupted run the text she collected was cut off.

Both results match what the CLAUDE.md contributor guide in anthropics/anthropic-sdk-csharp describes. Streamed `tool_use`, `server_tool_use` and `mcp_tool_use` blocks start with `input: {}`. The real JSON follows as `input_json_delta` fragments.

Her code needs to collect those fragments and fold them back into the block they belong to, rather than trusting the starting `input`. It also cannot assume the collected text is whole, because the guide warns that the fragments may be truncated when the stream stops early.